**Briefing: design lessons in the TRES Finance ERP rule skill**

The TRES Finance plugin's tres-erp-rule-suggestions skill helps crypto organizations map transactions to their chart of accounts (CoA). It records lessons that it tells Claude to apply proactively, before the user hits the same issues. Four of them concern account structure and checking the result.

*Cost basis versus chart of accounts.* An organization's cost basis mode, such as by_asset or by_wallet, may not line up with how its CoA is organized. When that happens, Claude is told always to present the option of changing the cost basis strategy so that it matches the existing CoA. The skill describes this as often the cleanest path.

*Inventory rules.* Each significant asset class gets a separate inventory rule. Combining multiple asset classes in one inventory rule is forbidden because, according to the skill, it breaks reconciliation.

*Realized gains and losses.* Separate gain and loss accounts are not assumed. The skill notes that users may prefer one combined Realized Gain/Loss account, typically of type `other_expense`, and it instructs Claude always to ask during gap analysis.

*Validation.* The Tres Finance presync report is treated as the ground truth. Claude exports it twice: before designing rules, to understand the current state, and after applying them, to validate coverage. Three key signals are read from it:

- `no_account_matched` errors;
- the `COA Mapping Rule` distribution;
- the net balances of clearing accounts.